A Developer API key scoped to one workspace is the credential to use when you develop or debug Claude API calls in a browser on your own computer, for example with the Anthropic TypeScript SDK. Pick a workspace that contains no production data. Give the key a short expiration too, a setting chosen at the time the key is created. This advice covers local development and debugging; otherwise, Claude API requests should come from your own back end.